**Q: How do I phrase a prompt so the model changes my avatar photo rather than redrawing it? Looking for the actual wording QuickDesign recommends.**

The verb library in the QuickDesign skill's avatar reference lists six edit-style triggers as the default for avatar edits. In each, `@Image1` is the label for the uploaded avatar photo:

- "Edit @Image1 to add..."
- "Modify @Image1 by adding..."
- "Take @Image1 as-is and only change..."
- "Preserve every pixel of @Image1 except for..."
- "Keep @Image1 unchanged. Add..."
- "Same exact image as @Image1, but with..."

According to the reference, edit-style wording nudges `nano-banana-2` toward in-place modification of the photo. The skill is part of the quickdesign plugin in anthropics/claude-plugins-community.